**How to prepare a Windows machine for Zoom Video SDK development**

These steps follow the `video-sdk/windows` skill of the partner-built Zoom plugin in Anthropic's knowledge-work-plugins repository. They take a developer from a bare machine to the opening lines of a C++ file that uses the Zoom Video SDK for Windows.

1. **Check the operating system.** The skill requires Windows 10 at version 1903 or later, or Windows 11.
2. **Pick an architecture.** x64 is the recommended choice, and x86 and ARM64 are also listed.
3. **Install Visual Studio.** Either 2019 or 2022 is accepted, in the Community, Professional or Enterprise edition.
4. **Add the C++ workload.** In the Visual Studio Installer, select "Desktop development with C++" with the MSVC v142 or v143 compiler and the Windows 10/11 SDK. The C++ CMake tools are optional.
5. **Confirm the Windows SDK version.** It must be 10.0.19041.0 or later.
6. **Add .NET support if the application is written in C#.** That case calls for .NET Framework 4.8 or later and a second workload, ".NET desktop development", with the .NET Framework 4.8 targeting pack and C++/CLI support.
7. **Start the C++ file.** The skill's quick start opens with one Windows header, three Zoom headers and a namespace macro:

```cpp
#include <windows.h>
#include "zoom_video_sdk_api.h"
#include "zoom_video_sdk_interface.h"
#include "zoom_video_sdk_delegate_interface.h"

USING_ZOOM_VIDEO_SDK_NAMESPACE
```

After these lines the quick start goes on to create the SDK object, initialize it and join a session. If the build fails, the skill points to its Build Errors Guide at `troubleshooting/build-errors.md`.